The Communication APIs of the Zoom Apps SDK (`@zoom/appssdk`) are two methods, `zoomSdk.connect()` and `zoomSdk.postMessage(options)`. `connect()` takes no arguments and connects to other instances of the app, linking the main client and the meeting. `postMessage` takes a `payload`, which is passed as a string produced by `JSON.stringify(...)`. In the example, `{...}` stands for the app's data.

```javascript
await zoomSdk.connect();
await zoomSdk.postMessage({ payload: JSON.stringify({ type: 'update', data: {...} }) });
```